**Half of an opt-in caught in code review**

A pull request for a hotel concierge chatbot claims to turn on an early-access Claude capability. The reviewer sees that the author changed the method path and nothing else, so the request never says which capability it wants.

In the Anthropic TypeScript SDK, using a beta feature on messages takes two steps. The call goes through the client's `beta` property, which exposes most beta API features, as `client.beta.messages.create()`. The request then names the feature by adding its beta header, an identifying string, to the `betas` field. The reviewer suggests this version, which enables context editing:

```typescript
const client = new Anthropic();
const response = await client.beta.messages.create({
  model: "claude-opus-5-6",
  max_tokens: 1024,
  messages: [{ role: "user", content: "Which floor is the pool on?" }],
  betas: ["context-management-2025-06-27"]
});
```

A different beta feature needs its own header in `betas`.